**Subagents for verbose work in Claude Code**

A Claude Code subagent works in its own context and hands only a summary back to the main conversation. That makes subagents a good fit for verbose operations such as running tests, fetching documentation, or processing log files. They are not free, because a subagent's requests still draw on your usage. You can spend less by choosing a smaller model for a subagent or by running every subagent on one model. For simple subagent tasks, the subagent configuration can specify:

```text
model: haiku
```